A Claude Agent SDK session can still be subject to policy from the machine it runs on after `settingSources: []` (Python: `setting_sources=[]`) has turned off user, project, and local settings. An MDM plist, registry policy, or managed settings file on the host is loaded independently of that option. This input is called endpoint-managed policy, and the way to stop it from loading is to delete the plist, registry policy, or file from the host.